# Postmortem (illustrative): a Claude cost search that crowned the wrong configuration

**Background.** A team migrating a Claude app searched a grid of cells, each one model tier at one effort level, for the cheapest that met a pre-registered quality floor on its eval. The latest promoted passing cell is called the incumbent. Its cost, c*, is what every later probe has to be projected to beat.

**What happened.** A cell cleared the floor on a single run, by a margin smaller than the noise bar (the run-to-run spread seen in baseline repeats). The team promoted it and moved c*. The walk stepped down, the lower tier failed, and the team read that failure as support for the incumbent. At the final confirm the incumbent fell below the floor.

**Contributing causes.**

1. Promotion on one run. A cell whose margin sits inside the noise bar needs a second run (n >= 2) before c* moves. Swings of this size have been measured: one winner passed at 11 of 20 and later drew 6 of 20 with nothing changed.
2. A misread step down. A fail on the lower tier carries no information about whether the pass above it was real.
3. Late detection. The confirm exposed the false pass only after the cells it had pruned, the true winner among them, were gone.

**What the opposite error would have cost.** A false fail merely moves the walk one cell right, to higher effort on the same tier, so it is the cheaper mistake. It still has a safeguard: a fail inside the noise bar of the floor is re-tested before the walk steps right because of it.

**Action.** The harness now blocks promotion of a near-floor cell until its second run is recorded.